**The `skills:` field and `context: fork` in Claude Code**

Claude Code offers two ways to combine skills (reusable instructions, knowledge, or workflows) with subagent-style isolation. The `skills:` field lets a custom subagent, an isolated worker that can carry its own instructions, preload specific skills. The setting below works from the skill's side and makes a skill run in an isolated context:

```
context: fork
```

The first brings skills into a subagent, and the second moves a skill's execution out of the main conversation.